**Comparing the Cart, Checkout and Spend-Request Tools in Shop for Claude**

The Shop plugin for Claude lets a shopper who is ready to buy check out instantly with Shop.app, and its marketplace listing says that every purchase directly supports the brands the shopper loves. Twelve of the plugin's tools fall into three families, named for carts, checkouts and spend requests. Each tool name pairs a verb with one of those objects, which makes the families easy to compare.

| Verb | Cart | Checkout | Spend request |
|---|---|---|---|
| create | `create_cart` | `create_checkout` | `create_spend_request` |
| get | `get_cart` | `get_checkout` | `get_spend_request` |
| update | `update_cart` | `update_checkout` | `update_spend_request` |
| cancel | none listed | none listed | `cancel_spend_request` |
| complete | none listed | `complete_checkout` | `complete_spend_request` |

All three families share the verbs create, get and update. The cart family stops there, with three tools in total. Checkout adds a fourth, `complete_checkout`. The spend-request family is the largest at five tools, because it has both `complete_spend_request` and `cancel_spend_request`.

Two differences help in recalling the names. The verb "complete" appears for checkouts and spend requests but not for carts. The verb "cancel" appears only once, for spend requests, so the Shop listing includes no cancel tool named for a cart or a checkout. The listing presents these tools by name and does not define what a spend request is or how the three families interact during a purchase with Shop.app.